Two features in a cinema chain's app share one cheap configuration. The showtime chat works well. The refund agent, which follows a long prompt to look up a booking, check policy and confirm the amount, sometimes quits partway or never verifies the total.

Both run Claude Haiku 5.5 with `output_config.effort` set to `low`. That level is the cheapest and fastest, and it suits chat, short tool tasks and simple, high-volume requests, so the showtime chat can stay as it is. Long agent prompts are where the trade-off appears: at `low`, Claude Haiku 5.5 is more likely to skip a search, stop early or skip a check, which matches the refund agent's symptoms.

The developer should give the refund agent its own level. On Claude Haiku 5.5, `medium` is the default for most work, and `high` is recommended for longer agent tasks.